Each time the proxy token changes, an on-call engineer's script restarts every machine process that hosts his team's coding sessions. He wrote it assuming the token is read once at launch.

The script is unnecessary for a Claude Code self-hosted runner (public beta on Team and Enterprise plans) that uses `--proxy-authorization-command` or `--proxy-authorization-file`, available in Claude Code v2.1.238 or later. The runner sends proxy traffic through its own local listener. For each connection the listener opens to the egress proxy, the runner runs the command or reads the file again and adds the result as the `Proxy-Authorization` header. New connections carry the rotated token with no restart.

Rotation doesn't cut off existing traffic, though. A connection that's already open stays usable with the old token until the proxy closes it or the runner exits.